**Airia and Alignmt AI**

Airia and Alignmt AI are governance-oriented integrations built on the Claude Compliance API. Airia gives security and risk teams policy enforcement, automated compliance reporting and continuous audit trails across Claude usage. Alignmt AI transforms Compliance API activity into a risk-scored inventory of every AI resource, surfacing autonomous automations, write-capable connectors and sensitive-data exposure.